# Picking the right instructions for each EFS job on Amazon Bedrock

Several sets of instructions cover Enterprise Frontier Safeguards (EFS), and a team on Amazon Bedrock, where EFS is in beta, needs different ones for different jobs. The table matches each job to its starting point.

| Job | Where to go |
| --- | --- |
| Get access to EFS on Bedrock | AWS, not the Claude Console |
| Set up EFS for your own use | AWS's setup guide |
| Handle storage, keys, or Safety Cases | AWS's setup guide again |
| Offer EFS to your own customers | "Offer Enterprise Frontier Safeguards on Amazon Bedrock" |
| Use the Cyber Verification Program | The program's requirements for Bedrock |

AWS's setup guide is at https://docs.aws.amazon.com/bedrock/latest/userguide/anthropic-efs-enterprise-data-controls.html.

**Why storage, keys, and Safety Cases point to AWS.** The other pages of Anthropic's EFS guide are written around the Claude Console. Since EFS on Bedrock is obtained and configured through AWS, those Console-based pages aren't the reference for a Bedrock deployment.

**Why serving customers is its own row.** Using EFS and providing it to others are treated as separate cases. An organization that plans to pass EFS on to its customers follows "Offer Enterprise Frontier Safeguards on Amazon Bedrock" as a replacement for the Bedrock setup page.

**Why the Cyber Verification Program has a row.** An organization that wants the program together with EFS on Bedrock should check what the program needs on that platform.